An MCP server that asks for values in Claude Code but goes missing in Cowork or claude.ai chat probably depends on `${user_config.*}` values. Among the three plugin surfaces, Claude Code is the one that asks the user to fill these in. Cowork skips the server if any option it refers to lacks a default, since Cowork has no prompt to collect the value. For chat, the condition is location: a `${user_config.*}` reference inside the server's URL causes chat to skip that server.